**Comparing the Listing Tools in the Amazon Selling Partner Plugin**

Four components of Amazon Selling Partner, a beta plugin that links Amazon Seller Central to Claude, work on product listings. Three are skills and one is a slash command. The descriptions below follow the plugin's Claude marketplace page.

| Component | Type | Starting point | What it does |
|---|---|---|---|
| `listing-compliance` | Skill | Before any listing write | Identifies which Amazon listing and regulatory requirements apply |
| `listing-buyability` | Skill | A listing isn't buyable | Diagnoses why, then relays the specific reason and the next step |
| `listing-issues` | Skill | Issues are reported on a listing | Reads the issues, prioritizes them and fixes the problems |
| `/sp-fix-listing` | Command | Listings are suppressed or inactive | Finds them and fixes them, with the seller's approval |

Timing sets `listing-compliance` apart. It is a pre-flight compliance gate, meaning that it comes ahead of a write to a listing. The requirements that it considers include FDA, EPA, CPSC, FCC, FTC, disclosures, GTIN and category gating.

The other two skills respond to existing trouble. To explain an unbuyable listing, `listing-buyability` checks the three things that make a listing buyable, and two of those are a complete product and a valid purchasable offer. By contrast, `listing-issues` handles problems that show up as reported issues: attributes that are missing or invalid, and suppressions tied to an issue. It reads each issue's severity and enforcement and then prioritizes.

Suppression therefore appears twice. The `listing-issues` skill covers suppressions connected to a reported issue, while `/sp-fix-listing` locates a seller's suppressed or inactive listings and repairs them with approval.